Claude Tag's context update went live across the product on August 13, 2026, the day Anthropic announced it. The update lets Claude use context from across a Slack channel to decide when to contribute. Claude Tag itself, which adds Claude to a channel to work alongside a team, is available for Claude Teams and Enterprise customers.